**The MCP Security IG and authorization mechanics**

The Model Context Protocol (MCP) Security Interest Group treats authorization protocol mechanics as out of scope. OAuth flows, scopes, client registration and token handling belong to the Authorization Interest Group (Authorization IG) and the Working Groups it has spawned. Three topics sit at the boundary between the two groups: token confusion, audience mismatch, and SSRF in metadata discovery.